**I work on a network that can't reach our git host, and Claude Code seems to fail a marketplace refresh every single time I start it. What is it doing, and am I going to lose the marketplace I already have?**

Your existing checkout stays where it is. The repeated failure comes from auto-update. In each session, for any plugin marketplace that has auto-update on, Claude Code runs a background check of the marketplace's git host for new commits. If the host can't be reached, Claude Code attempts to clone the marketplace again, and without a connection that clone fails as well. The cycle repeats in the next session. Setting `CLAUDE_CODE_PLUGIN_KEEP_MARKETPLACE_ON_FAILURE=1` skips the re-clone for a checkout that already contains `.claude-plugin/marketplace.json`.